# Choosing how to get output from a Ruby `MessageStream`

After calling `client.messages.stream` in the Anthropic Ruby SDK, you hold a `MessageStream` and have several ways to read it. The right one depends on what you want back and when.

| You want | Use | Behavior |
|---|---|---|
| Text shown as it arrives | `stream.text.each` | Iterates over just the text deltas |
| The finished text as one value | `stream.accumulated_text` | Blocks until the stream is fully read, then returns all `text` content blocks concatenated |
| The whole `Message` object | `stream.accumulated_message` | Blocks until the stream is fully read, then returns the accumulated `Message` |
| Only to wait for the end | `stream.until_done` | Blocks until the stream has been read to completion |
| The `Message` inside an event loop | `MessageStopEvent` | Yielded once a full `Message` has accumulated, exposed as `event.message` |

**Live display.** A terminal program that prints a greeting from `claude-sonnet-5-6` needs only the deltas:

```ruby
stream = anthropic.messages.stream(
  max_tokens: 1024,
  messages: [{role: :user, content: "Say hello there!"}],
  model: :"claude-sonnet-5-6"
)
stream.text.each { |text| print(text) }
```

**Text or message.** Pick `accumulated_text` when the words are all that matter, because it joins the `text` blocks only. Pick `accumulated_message` when you need the `Message` object itself.

**Events first, message afterward.** You do not have to give up one for the other. Once `stream.each` has consumed the entire stream, `stream.accumulated_message` still returns the final message, so `stream.accumulated_message.to_json` works after the loop. To handle the message without leaving the loop, match the stop event:

```ruby
stream.each do |event|
  case event
  when Anthropic::Streaming::MessageStopEvent
    puts(event.message.to_json)
  end
end
```